ID lookup, data, analyst research, articles, a screener, and fund holdings are the six subjects that appear in the tool names of one Claude marketplace listing. The exact identifiers are `morningstar-id-lookup-tool`, `morningstar-data-tool`, `morningstar-analyst-research-tool`, `morningstar-articles-tool`, `morningstar-screener-tool`, and `morningstar-fund-holdings-tool`. Together they make up the tool list of the Morningstar connector, which can be added to Claude.